**Q: Can my research agent in Claude Managed Agents still follow links from page to page, or did the fetch restriction end that?**

Following links still works. The October 7, 2026 change limited `web_fetch` to URLs that have already appeared in the session, and a page that `web_fetch` returned earlier is a qualifying place. So are a `web_search` result and the text of a user message.

A URL doesn't count when it appears only in Claude's own output, the agent's system prompt, an attached document, or the output of a tool such as `bash`, `read`, or an MCP tool. Fetching one of those returns a `url_not_in_prior_context` error result to the agent. The restriction reduces the risk of data exfiltration.